**We've got a mix of Macs and Windows PCs, and a script that prints our Claude Platform on AWS key lives at a different path on each. How does Claude Desktop on 3P handle that?**

It has a field for each path. With **Credential kind** set to **Helper script**, enter the script's absolute path in **Helper script**, which sets the key `inferenceCredentialHelper`. For a deployment that covers both macOS and Windows devices, put the Windows absolute path in the optional **Helper script (Windows)** field, which sets `inferenceCredentialHelperWindows`.

The script has to be present on each device, where it prints the key so that the key isn't stored in the configuration. You also fill in **Workspace region** and **Workspace ID**, as with every method for Claude Platform on AWS.